Stats, settings, the owner and the chosen species of Anthropic's example desk pet are NVS-backed (NVS is where the device persists the pet choice), and the claude-desktop-buddy firmware keeps them in `src/stats.h`. The pet can also be a custom GIF character instead of an ASCII one. Decoding those GIFs and rendering them is the job of `src/character.cpp`.

```
src/
  stats.h
  character.cpp
```